Availability of your own certificates matches the availability of MCP tunnels in Claude Enterprise. The term "your own certificates" refers to installs in which you create the certificate authority (CA) and, optionally, the server certificate for the tunnel stack's proxy, and an Owner or Primary Owner adds the CA in claude.ai. It takes in two options, "your own CA" and "your own server certificate". Check the availability of MCP tunnels and you have the answer for both.